**`ResultMessage.structured_output` (Claude Agent SDK)**

`structured_output` is a field of the final `ResultMessage`, the message that the Claude Agent SDK yields when the agent has finished its work. For an application that uses structured output (typed JSON responses) together with partial message streaming, this field is where the validated JSON is found. The `input_json_delta` chunks delivered earlier in the same stream have not been validated. A Python handler can tell the final message apart by its type:

```python
from claude_agent_sdk import ResultMessage


def handle(message):
    if isinstance(message, ResultMessage):
        print(message.structured_output)  # validated result
```